An operations manager at a logistics firm wants to give Claude written instructions, a specialist helper, and links to two apps for one recurring job. He would rather hand his colleagues one thing to install than three separate pieces.

A Claude Cowork plugin does this. It bundles skills, subagents, and connectors into a single installable package built around a specific job. Skills are step-by-step playbooks, subagents are purpose-built assistants for particular kinds of work, and connectors are the MCP integrations with outside tools that the plugin depends on.

The manager doesn't have to fill all three slots. A plugin can include any combination of them, so a package might hold only skills, or skills with connectors, or all three together. His job happens to call for the full set, and one plugin can carry it.